**Q: I set `chatsAndSessions` to `required` on our usage tag in Claude Desktop on 3P, so every bit of usage in the collector should now be tagged. Right?**

Not quite. With `chatsAndSessions` set to `required`, the first message of a chat or session outside a project waits until the tag has a value, and so does the creation of a scheduled task. The setting isn't a guarantee, though. A scheduled task that already exists, for example, doesn't ask for the value, so usage without the tag can still reach your collector. Claude Desktop versions before 19.28495.1 also ignore the `chatsAndSessions` field altogether. When you total cost by tag, allow for some usage that has no value. Usage tags are a beta feature.